A data engineer at an agency, Tomasz, has to pull ad performance numbers from Snapchat into an internal dashboard. He is worried about the usual mistakes: requesting the wrong level of detail, missing later pages of results, or misreading the spend column.

The skill that addresses this is `snapchat-ads-api-report-plan`, part of the Snapchat Ads – Automations.app plugin in the Claude marketplace. It drafts Snapchat Marketing API reporting requests, and it checks four things: stats grain, windows, pagination and spend units. Those checks line up with Tomasz's concerns. Grain is the level of detail of the stats, pagination concerns results split across pages, and spend units determine how the spend figures should be read. After adding the plugin to Claude, he can use `snapchat-ads-api-report-plan` to draft the requests for his dashboard and have them checked on those four points.